**Judging a new model on your own tasks**

Public scores for a newly released model reveal little about how it handles a particular scientist's work. A personal benchmark that can be rerun shows within minutes whether the model is better at that work, and it pairs with a decision, made ahead of time, about how to act on an improvement. Building such a benchmark is taught in AI Fluency for Scientists (beta) on Claude Academy, under the title "Set benchmarks for the progress that matters to you".